Trained at the bench, a hematologist distrusts labels that come out of a model. She wants evidence that the cells called T cells, B cells and monocytes express the genes she would expect.

Marker validation, from the scvi-tools label transfer guide in Anthropic's bio-research plugin, checks scANVI predictions against known marker genes: CD3D and CD3E for T cells, CD19 and MS4A1 for B cells, CD14 and LYZ for monocytes.

```python
markers = {
    'T cells': ['CD3D', 'CD3E'],
    'B cells': ['CD19', 'MS4A1'],
    'Monocytes': ['CD14', 'LYZ']
}

for ct, genes in markers.items():
    ct_cells = adata_query[adata_query.obs['predicted_cell_type'] == ct]
    if len(ct_cells) > 0:
        for gene in genes:
            if gene in adata_query.var_names:
                expr = ct_cells[:, gene].X.mean()
                print(f"{ct} - {gene}: {expr:.3f}")
```

The loop prints each marker's mean expression among the cells predicted as that type. It skips types with no predicted cells and genes absent from `adata_query.var_names`.